A failed commit in a Claude Desktop Code session can come from the sandbox rather than from Git itself. Starting with v5.11492.5 (2026-11-13), a sandboxed shell command could not commit in a worktree unless the session had been started in that worktree or had been given it. Creating, relocating and deleting worktrees from the sandbox failed too, which covered three subcommands of `git worktree`: `add`, `move` and `remove`.